A product manager starts with a query from Amplitude, builds a Canva deck from it and then posts the link in Asana, staying in one Claude conversation throughout. Anthropic offered this scenario as an illustration in its April 23, 2026 announcement. It stood for a pattern the company said it had observed: people frequently connect more than one app and combine them within a single conversation, using what Anthropic calls connectors in the Claude apps.